**Q: We run payroll twice a month through QuickBooks Payroll. I gather the connector call only gives the latest run, so the earlier one has to come from somewhere else?**

You have it right. For QuickBooks Payroll, the month-end-prep skill in Anthropic's Small Business plugin uses `qbo_payroll_get_company_last_payroll_run`, which returns the most recent run with its totals. Runs from earlier in the month are in the payroll summary export, so a business with two runs finds the first one there. The skill adds a warning to confirm the field names before the first close. The month's totals are then checked against the ledger's payroll expense in Step 5a of the skill.